cloudflared makes the only kind of connection your firewall sees for an MCP tunnel on Claude Platform (research preview): egress on port 7844, over TCP and UDP. It is Cloudflare's open-source tunnel connector and has no relation to a Managed Agent. Its destination is the tunnel edge, the Cloudflare edge servers in these ranges:

- IPv4: `198.41.192.0/19`
- IPv6: `2606:4700:a0::/44`

No inbound port is opened.